**Q: Terraform won't let me tear down the Anthropic vault I created for testing. I never turned on any kind of lock. Why is it refusing, and how do I get rid of the vault?**

The lock is on by default. In the Anthropic Terraform provider, the `anthropic_beta_vault` resource has a Boolean argument, `deletion_protection`, that defaults to `true`. It controls whether Terraform refuses to destroy or replace the vault, and either action deletes the vault. Removal takes two steps in order: set `deletion_protection` to `false` and apply that change first, then destroy or replace the vault.

```terraform
resource "anthropic_beta_vault" "example_beta_vault" {
  display_name        = "Example vault"
  deletion_protection = false
}
```

The same sequence is needed for a replacement.